A Kubernetes secret called `mcp-tunnel` is the default destination for the results of `setup init` and `setup renew-cert`, but only when these MCP tunnels commands run in a Kubernetes pod, where it is auto-detected as `k8s-secret:mcp-tunnel`. A Docker Compose host gets no such default. There you must state the destination yourself, as `dir:/path` for a directory or `k8s-secret:NAME` for a secret, using `--output`. MCP tunnels on Claude Platform remain in research preview.